Data that Anthropic's safeguards systems retain for a Workspace can stay in Anthropic's storage (or, on a cloud provider's platform, that provider's storage), which is the `internal` choice. It can instead be routed to External Storage with the `external` choice, which names the destination in `external_storage_id` and starts applying only after the attach has taken effect. The Anthropic Terraform provider makes this selection through `inference_data_privacy.safeguards_storage` on the `anthropic_beta_workspace` resource.